Teamtailor is a plugin listed in the Claude marketplace. It lets a user chat with recruitment data held in Teamtailor, covering four kinds of records: jobs, candidates, pipelines and todos. The plugin works with the user's existing Teamtailor account, and its listing states that it respects that user's permissions.